Prompts alone have limits on what they can give Claude. Access to a filesystem inside a virtual machine goes further, because a folder there can hold executable code and reference materials next to written instructions. The recommended mental model for organizing such a folder is the guide you would hand to someone joining your team. A directory of this kind, used through Claude's VM environment, is what Claude Platform calls an Agent Skill.